**Presumably only startups downloaded Airtree's Claude Cowork course, since it came from a VC fund?**

The audience was wider than that. Airtree Partner Jackie Vullinghs told Anthropic that, at the time of the interview, the firm's published Claude Cowork onboarding course had been downloaded 700-plus times. The downloads came from individuals at startups, scaleups, other funds, legal firms and huge enterprise companies. Vullinghs read this as "a useful reminder that the desire to get up to speed on these tools cuts across company stage, sector, and roles." The course was released through Airtree's Open Source VC library.